An integration engineer downloads an attachment from a sandbox electronic health record (EHR) system. It arrives with a bare name and no file extension, though she knows it is a PDF.

The doc-extract skill in Anthropic's Claude for Healthcare plugin normally takes a file's format from its extension, so this file gives it nothing to go on. For files with no useful extension, as with downloaded EHR attachments, the skill accepts a `--content-type` flag holding the MIME type:

```bash
bun <this skill dir>/scripts/extract.ts <input-file> --content-type application/pdf
```

The missing extension also changes which extractor runs. Liteparse, the skill's usual PDF extractor, refuses extension-less files, so such PDFs go through the `pdftotext` fallback, which depends on poppler being installed. The `method` field in the JSON output reports which extractor produced her text.